An equity analyst at a small asset manager is curious how bigger investment firms split AI use between the people who research investments and the people who write software. T. Rowe Price offers an example. An article dated Sep 10, 2026 on Anthropic's Claude enterprise announcements page, titled "T. Rowe Price brings more of Claude to its investment process", reported on both groups. The firm's portfolio managers and analysts were working with Claude and Claude Cowork on fundamental research. Its developers were building investment tools with Claude Code. For someone in the analyst's own role, the products named were Claude and Claude Cowork, while Claude Code was the product the article linked to T. Rowe Price's developers.